**Programmatic tool calling among the server-side tools**

Programmatic tool calling belongs to the Claude API's server-side tools. Claude composes several tool calls into a single script, and the script executes in the code execution container. Each time the script invokes a tool, the container pauses and the call executes; the result then returns to the running code. From there the script processes it with normal control flow, and its final output is the only part that goes back to Claude.